**Pairing session notes: two inputs to get right in the Connect workload wizard**

Priya showed Tomas how to connect their on-premise Kubernetes cluster to the Claude API with Workload Identity Federation (WIF). They opened `platform.claude.com/keys/workload-identity` in the Claude Console, clicked **Connect workload** and chose the **Kubernetes** tile. Priya explained that the wizard registers the issuer, then creates a service account and a federation rule, and that identical values could go to the Admin API.

The first input was the signing keys. Their issuer, `https://kubernetes.default.svc.cluster.local`, is not reachable from the public internet, so they selected the **inline** JWKS source. Tomas ran this inside the cluster:

```bash
kubectl get --raw /openid/v1/jwks
```

He was about to copy the entire response when Priya stopped him. The issuer takes the contents of the `keys` array, without the outer `{"keys": [...]}` object:

```json
{
  "name": "onprem-k8s",
  "issuer_url": "https://kubernetes.default.svc.cluster.local",
  "jwks": {
    "type": "inline",
    "keys": [{ "kty": "RSA", "kid": "...", "n": "...", "e": "AQAB" }]
  }
}
```

The second input was the rule's `subject_prefix`, which is matched against the token's `sub` claim. Tomas proposed `system:serviceaccount:inference:*` to save effort later. Priya pointed out that a final `*` means prefix matching, so every service account in the `inference` namespace would map to the same Anthropic service account. That is acceptable only if all of them should. Their namespace held unrelated workloads, so they entered the full value `system:serviceaccount:inference:inference-worker`.